A developer of a personal-fitness coaching product has drafted two lists for the company's agents: eight sports-science sites they may read, and three supplement sellers they must avoid. She plans to put both in the server's settings.

Self-hosted Claude Managed Agents accepts only one of them as the server-wide domain list. `web_tools.allowed_domains` limits agents to the listed domains and their subdomains, while `web_tools.blocked_domains` blocks the listed domains, and the two can't be combined. Here the allow list is enough, since the three sellers aren't among the eight permitted sites. She adds `web_tools.allowed_domains` to the settings file and applies the change, which also turns on `web_search` and `web_fetch` if they were off.

Neither list limits search queries. Each query an agent makes still goes to the search service that the inference provider uses.